Starting a chat feature for a museum audio guide, a Go developer reads a ticket that says the backend must use Claude API version `2026-10-21`. He copied an import line from an older internal project and can't tell whether it meets the requirement.

For the Anthropic Go SDK, the release that matters is 2.0.0, the first version to use API version `2026-10-21`. Its module path is `github.com/anthropics/anthropic-sdk-go/v2`. The SDK's major version determines the API version, since requests use the one that was current when that major version was released. He should therefore look for the `/v2` path in his imports:

```go
import (
	"github.com/anthropics/anthropic-sdk-go/v2"
	"github.com/anthropics/anthropic-sdk-go/v2/option"
)
```

The first package is imported under the name `anthropic`. He installs the module with `go get github.com/anthropics/anthropic-sdk-go/v2`.